**I assumed that once Claude has tools, the number crunching happens in code somewhere. Isn't that how tool calling works?**

Not with regular tool calling, where tool results return to the model. In the Claude Cookbook expense example (November 24, 2025), `claude-sonnet-4-6` picked out each engineer's approved travel expenses itself, summed them line by line in its text reply and compared every total with the budget. For Bob Martinez it wrote $180.16 + $10.07 + $20.76 = $210.99, under the $5,000 limit.

Programmatic Tool Calling (PTC) is the Claude API feature designed for what you describe. Claude writes code that calls the tools and processes their large results inside the Code Execution environment. To enable it, add the `allowed_callers` field to each tool that code should call; tools without that field default to model-only invocation.